The follow-up request to a mixed `tool_use` response in the Claude Messages API, where a server tool such as web search waits behind client tools that your code runs, has three parts. Keep earlier messages and add the response's `content` unchanged as an `assistant` message. Add a user message of only `tool_result` blocks, one per client `tool_use` block and none for the waiting call. Reuse the same `tools`. Resumable Messages (beta) requests follow different steps. Python SDK, where `execute_tool` is your function that runs a tool:

```python
messages.append({"role": "assistant", "content": response.content})
messages.append({"role": "user", "content": [
    {"type": "tool_result", "tool_use_id": block.id,
     "content": execute_tool(block.name, block.input)}
    for block in response.content if block.type == "tool_use"
]})
response = client.messages.create(
    model="claude-opus-5-6", max_tokens=1024, messages=messages, tools=tools
)
```